A wedding photographer wants to send one couple a booking link meant to be used once, and she also wants to review the places she has set up for meeting clients. She asks which tools in Claude deal with links and places.

The Calendly listing in the Claude marketplace includes two link and sharing tools and one meeting location tool:

```
scheduling_links-create_single_use_scheduling_link
shares-create_share
locations-list_user_meeting_locations
```

The first name matches her request for the couple, since it refers to creating a single-use scheduling link. The second is named for creating a share. The third is named for listing a user's meeting locations, which fits her review. Each has a different prefix: `scheduling_links-`, `shares-` and `locations-`. Sharing scheduling links is one of the tasks the listing says users can do through simple conversations once Calendly is added to Claude.